**Twenty-four tools for MSCI data in Claude**

Twenty-four tools make up the set that MSCI lists for reaching its proprietary data and analytics from Claude. Most of their names carry one of six markers: `index`, `pa`, `pci`, `tpm`, `rai` or `at`, as in `get_index_dashboard`, `get_pa_help`, `get_pci_measure_detail`, `get_tpm_context`, `get_rai_results` and `get_at_server_info`. One tool, `calculate_metrics`, has none of these markers. All 24 belong to the MSCI Connector in the Claude marketplace.